**An MCP client won't begin the OAuth flow**

Sometimes a Model Context Protocol (MCP) client declines to start authorization at all. Two things in the authorization server's metadata are worth inspecting. One is its `issuer`, which has to match what the MCP server publishes in its Protected Resource Metadata (PRM) document. The other is a field whose absence some clients tolerate and other clients treat as a reason not to connect: `code_challenge_methods_supported`. In the MCP authorization guide's example servers, the metadata is found at the address set as `METADATA_URL`.